**One copy or two after an Agent SDK run**

Some Claude Agent SDK runs leave a transcript in two places, and others leave it in one. Two copies remain, a local file under the config directory plus the mirrored entries, when the session is new or when a resume finds nothing for that session in external storage. Just one remains when the transcript was actually loaded from external storage, since the local file is removed as the run ends. In that case the sole durable record lives in the `SessionStore`, the adapter passed as `sessionStore` in TypeScript or `session_store` in Python.